**I'm new to administering our organization on the Claude API. One of our service accounts is in a workspace, but I can't remember what role we gave it. Is there a call that tells me?**

Yes. Call Get Service Account Workspace Member with the workspace ID and the service account ID:

```
GET /v1/organizations/workspaces/{workspace_id}/service_accounts/{service_account_id}
```

It returns a `ServiceAccountWorkspaceMember` object, which is the membership record linking that service account to that workspace. The field you want is `workspace_role`: it holds the role the service account has in the workspace you named, with a value such as `"workspace_admin"`. To make the request you need an OAuth access token with the `org:admin` scope, since Admin API keys don't work on this endpoint.